Kwame leads customer support at a bike retailer. His workspace holds six agents, but his staff should reach only the two that draft replies once the server goes online.

The TypeScript MCP server for Claude Managed Agents (`managed-agents/mcp-server-typescript` in anthropics/claude-quickstarts) handles this with `ALLOWED_AGENT_IDS`, a comma-separated list of agent IDs found in `.env.example`. It should be set before deploying, because otherwise the HTTP bearer token reaches every agent in the workspace.

When the list is set, `list_agents` returns only those agents, and `get_agent` and `create_session` refuse anything else. Every tool that takes a `session_id` first checks that the session belongs to one of the listed agents, so a session of another agent is out of reach too. The check lives in `src/scope.ts` together with ID validation, and every tool goes through it. Kwame lists his two agents' IDs.